**Does a warm clone help equally at any capacity?**

*We pre-warmed the clone and startup was nearly instant at `--capacity 1`. After raising capacity to 4 it's slower again. I assumed the warm clone removed all the git cost.*

It removes different amounts depending on capacity. At `--capacity 1`, a Claude Code self-hosted runner (public beta on Team and Enterprise plans) checks out directly under `--base-dir`: it fetches the requested ref into its canonical clone, detaches `HEAD` and resets hard to that ref, which is near-instant when little has changed. At any `--capacity` above 1, the runner still fetches into the canonical clone, but then checks out a separate worktree from it for each session. There the pre-warmed clone saves the download, while every session still pays for the checkout.